**What happens to a Safety Case after a reply is sent?**

The case closes. On Claude Models on Google Cloud (Anthropic managed), answering a Safety Case and closing it are one action, performed with `POST /v1/compliance/review/cases/{id}/respond` in the Safety Cases API. Being able to read the case through `complianceReviewCases.get` does not authorize this step. Google Cloud IAM checks `complianceReviewCases.update`, which a caller using predefined roles obtains through `roles/claude.admin` and not through User or Viewer.